Before any database migration, Viktor's team expects a proposal in a fixed order: affected tables, then steps, then rollback. He has been pasting that checklist into every prompt he sends his planning agent.

The TypeScript Agent SDK has a dedicated place for it. The `query()` option `planModeInstructions` is a string of custom workflow instructions for Claude Code's plan mode. When `permissionMode` is `'plan'`, the string replaces the default plan-mode workflow body.

```typescript
import { query } from "@anthropic-ai/claude-agent-sdk";

for await (const message of query({
  prompt: "Split the customers table",
  options: {
    permissionMode: "plan",
    planModeInstructions:
      "List affected tables, then migration steps, then a rollback procedure.",
  },
})) {
  console.log(message);
}
```

His text replaces the default body and is not appended to it, so it should describe the whole workflow he wants. The CLI still adds its plan-mode preamble and a footer that tells Claude how to hand over the plan.